`claude-opus-5`, `claude-opus-5-5` and `claude-opus-5-6` form the Claude Opus 5 series, and each has Active status, which Anthropic defines as fully supported and recommended for use. Their tentative retirement dates are not sooner than July 24, 2027, September 22, 2027 and December 21, 2027, in that order. The dates apply on Anthropic-operated platforms such as the Claude API. Amazon Bedrock and Claude Models on Google Cloud (Google managed) are partner-operated and can differ.